**Attach failed with a message that the workspace can't move to our own storage. It's a Legacy ZDR workspace. Now what?**

Create a new workspace with the bucket already attached. Ordinarily, attaching a customer-owned bucket through the Admin API moves a workspace on Legacy Zero Data Retention (ZDR) to Enterprise Frontier Safeguards (EFS, in beta). When the request fails with the `message` you describe, send the same `inference_data_privacy` settings in a Create Workspace request instead. The new workspace uses EFS, even if your organization has Legacy ZDR.

The Claude Console on Claude Platform on AWS starts from a new workspace anyway. There, an organization with a Legacy ZDR arrangement creates a workspace and selects the **Enterprise Frontier Safeguards** card and the bucket during creation.